A freelance consultant, Marcus, built a chatbot for a dental supply company and left the client a written checklist of pages to visit in their API account. The client's office manager now calls to say that one of the page names on the checklist doesn't appear anywhere.

One possible cause is the Claude Console's new navigation. When Anthropic grouped Console pages into sidebar sections such as Messages and Agents, a few pages were renamed or merged, according to its changelog: "A few pages are renamed or merged." The entry doesn't list which ones. Marcus can open the Claude Console, look through the short menu that each section opens, and update his checklist wherever a page now has a different name or has been combined with another.